**A review on every pull request with Claude Code**

When a team wants every pull request to receive a code review automatically, Claude Code has an option aimed at exactly that outcome. The need differs slightly from automating PR reviews together with issue triage in CI, which the GitHub Actions or GitLab CI/CD integration covers. For automatic review of each PR, the option to choose is GitHub Code Review.